The scheduled tasks permission is an extra requirement for members whose Enterprise organization manages their access with custom roles. Such a member needs a role that includes this permission in order to use Claude Code cloud scheduled tasks (research preview, formerly routines), in addition to the organization's Scheduled tasks toggle being on. An Owner can add the permission in a role's **Remote sessions** section at **Organization settings > Roles**.